**Dropping an added profile exclusion in srt on Windows**

Leaving a path out of a later grant run does not make it readable again in Anthropic Sandbox Runtime on Windows (alpha). Paths excluded from the user-profile read grant are stored along with that grant and carry over. Built-in exclusions cannot be taken off by any means. Exclusions that a user or program added can be changed by supplying the wanted list and declaring it the complete added list. The option for that is `replaceExclusions: true`, or the flag `--replace-excludes`.